Anyone who wants to see what an audit from anthropics/single-agent-loop-kit produces can read the plan recorded on 2026-10-08 for the kit's support-desk example, which belongs to a fictional retailer. It holds per-subagent verdicts, the eval and a worklist. A reader will not find the measured numbers there, because they were taken out once the run had finished; the example-run README supplies a command that prints them from the logs the run recorded. The document is headed "Single loop plan" and sits at `examples/support-desk/example-run/plan/PLAN.md`.